**Q: I have a GCP service account key and don't see a service-account option under Google Drive in Claude Tag. Where does it go?**

It goes in a custom connector. Open **Organization settings > Claude Tag > Claude's connectors**, click **Add**, and select **Custom connector**. Enter a name such as `Google Workspace`, choose the credential type **GCP access token (with Service Account Key)**, put the JSON key file from Google Cloud Console in **GCP service account key (JSON)**, set **Allowed websites** to `*.googleapis.com`, and click **Connect**. A first credential for a service is on everywhere once saved.

That wildcard also covers Cloud Storage, so signed URLs and downloads of large Go modules can fail in channels where the connector is on. List the needed Google API hosts instead if Claude doesn't need Cloud Storage through this connector. Workspace data also requires domain-wide delegation.